**Running Claude Code on a remote machine from the desktop app**

Code that lives on a server you own, a cloud VM, or a dev container can be worked on without installing Claude Code there by hand, because the Claude desktop app performs that install on the first connection. Tasks can continue after the app disconnects, with one caveat: when you use a Claude account, an expired sign-in can halt the task. To set this up, add a connection first, then pick **SSH** in the Code tab's environment selector.